Two status values in a design-space-explore variant manifest keep a variant out of the ranking: `status: skipped` and `status: regeneration_failed`. A variant carrying either one receives no score, yet it stays visible, shown as an unevaluated option with its exclusion spelled out rather than vanishing without comment. This handling is applied before any scoring by trade-study-report, the trade study skill of the Claude for Manufacturing plugin.